A team that does its own safety review under Enterprise Frontier Safeguards has no way to review requests that were sent as batches. Anthropic also keeps those batches in storage, just as it does for other workspaces. Turning off Anthropic Human Review, the process in which approved Anthropic reviewers examine automated monitoring findings, changes nothing about that storage. Both points concern traffic sent through the Batch API.